Charges can land on a Claude Console account without its owner making a single request, if a stranger has picked up the account's credential and used it. That credential is the Claude API key, which carries the same kind of risk as a credit card number. Keys often escape by accident. Developers inadvertently commit them in plaintext to public GitHub repositories or type them into third-party tools, and this kind of exposure ranks among the most frequent causes of leaks.